Stepping through with a debugger, the developer of an astronomy club's observing-plan tool always finds the finished plan. At full speed, the same code often finds nothing. The only difference is how quickly it asks for files once the agent goes idle.

Timing explains it. In Managed Agents on Claude Platform, output files that the agent wrote to `/mnt/session/outputs/` appear in `files.list` only after a brief indexing lag of about 1-3 seconds following the `session.status_idle` event. Code that lists files right after that event should retry once or twice when the list is empty. In the TypeScript SDK, using the beta files call:

```typescript
import { setTimeout as sleep } from "node:timers/promises";

const listFiles = () =>
  client.beta.files.list({
    scope_id: session.id,
    betas: ["managed-agents-2026-04-01"],
  });

let files = await listFiles();
for (let i = 0; i < 2 && files.data.length === 0; i++) {
  await sleep(2000);
  files = await listFiles();
}
```

The two-second pause is this developer's own choice.